**Reviewing allowed sites before a Claude Desktop 3P update**

An egress host list may be all that keeps Claude off a site that also appears among an organization's allowed sites. For administrators who manage Claude Desktop on third-party (3P) from the Enterprise Admin Console and restrict Claude to allowed sites only, that protection ends with an update: the built-in browser then lets Claude open those sites whether or not the allowed egress hosts include them. Check the list under **Manage site permissions** while devices still run older builds. The version that introduces the behavior is Claude Desktop 20.12914.0.